**Q: After updating to Claude Desktop 18.19841.0, one machine can't reach our inference provider and another has updates turned off. We never changed our MDM profile!**

Local values that earlier versions ignored may now be applying. This affects devices whose profile sets only app-behavior keys, such as update and proxy keys. If the profile sets neither `disableAutoUpdates` nor a key that brings it in as related (such as `releaseChannel`), a local `disableAutoUpdates` lets the user turn off updates; setting the key in the profile stops that. If the profile sets neither `egressProxyUrl` nor a key that brings it in (such as `egressProxyPacUrl`), a local proxy that no longer works stops Claude Desktop from reaching your provider. Remove `egressProxyUrl` from the local configuration, or set the proxy in the profile.